Model access is one of the things a custom role governs on Claude Enterprise plans, configured on the Models tab of the role editor. The admin selects which models the role can use. Further settings are optional: a maximum effort level can be set per model, and a default model and a default effort level can be chosen for the role. As with everything in a custom role, these settings reach only members whose role is set to "Custom."